`clear_tool_inputs: true` is an optional setting of the `clear_tool_uses_20250919` strategy in the Claude API's context editing feature (beta `context-management-2025-06-27`). The strategy clears old tool results from the transcript. Adding the option widens the clearing to the `tool_use` parameters, meaning the inputs Claude supplied when it called the tool.

```json
{"type": "clear_tool_uses_20250919", "clear_tool_inputs": true}
```

The strategy is configured in `context_management.edits`. Claude Opus 5.6 and Claude Sonnet 5.6 get no warning before tool results are cleared, so test that they save to memory in time or use `exclude_tools`.